**Q: We love Claude Fable for long writing sessions, and the history piles up fast. Between Google Cloud and Foundry, where can we have it condense the chat on request?**

Three of the four offerings work. What you want is on-demand compaction, a Messages API beta: you send the conversation with the `compact-2026-09-04` beta header and this parameter, and Claude returns a summary block instead of a reply.

```json
"compaction": {"type": "summarize"}
```

Claude Fable 5.2, Claude Fable 5.1 and Claude Fable 5 can use it on Claude Models on Google Cloud, in both the Anthropic managed and Google managed offerings, and on Microsoft Foundry (hosted on Anthropic). Microsoft Foundry (hosted on Azure) lists no Fable model for the feature, so rule that offering out for this plan.